**Q: Total beginner here. I'd like my own app, not the server, to handle falling back after a Claude refusal. Do the SDKs give me anything for that?**

They do. Claude Platform calls this client-side fallback, and the SDKs implement it as middleware. Each SDK has its own names and options for that middleware, and it differs from one programming language to another. A snippet written for a different language's SDK may therefore use names or options that don't match yours. Look up your language in the Client-side fallback reference, which lists the middleware's names and options per SDK, its retry rules, and the differences between languages.